# Code review: a cleanup script for Claude API service account memberships

The script under review calls Remove Workspace From Service Account, part of the Claude API's beta organization API, and prints a message afterward.

```bash
curl https://api.anthropic.com/v1/organizations/service_accounts/$SERVICE_ACCOUNT_ID/workspaces/$WORKSPACE_ID \
    -X DELETE \
    -H 'anthropic-version: 2026-10-21' \
    -H "Authorization: Bearer $ANTHROPIC_API_KEY"
echo "Service account no longer belongs to $WORKSPACE_ID"
```

**The request is well formed.** The URL, the DELETE method, the version header and the bearer header are all correct. Please add a comment saying that `$ANTHROPIC_API_KEY` has to contain an OAuth access token with the `org:admin` scope. A reader going by the variable name might supply an Admin API key, which this endpoint does not accept.

**Reruns are safe.** The author asked whether the script needs a guard against running twice. It doesn't, because removal is idempotent: when the membership is already gone, the endpoint still answers 200.

**The final message overclaims.** It prints no matter what the API returned, and it can be false even after a 200. Suppose `$WORKSPACE_ID` is the default workspace and the service account has an explicit membership row there. Deleting the row reverts the account to the implicit `workspace_user` membership, so it still belongs to that workspace. If the membership was implicit from the start, the call does nothing at all.

**Suggested change.** Print a message only when the response body has `type` equal to `service_account_workspace_member_deleted`, and log the returned `service_account_id` (`svac_...`) and `workspace_id` (`wrkspc_...`). These fields echo the IDs named in the request, so word the message as "delete request succeeded" instead of claiming that the membership ended.